How much does it cost to find out which of three speed ideas works? A developer at a car dealership group asks this about a trade-in appraisal assistant built on the Claude API, hoping that testing is free because the code is already written.

Reading code and logs costs nothing, but timing a change means sending real requests to the Claude API, and those runs spend real API money. The current setup has to be timed beside each change, on the same tasks and from the same client, because latency varies with traffic load and time of day. Last week's numbers cannot be reused as the baseline.

For this reason `/claude-api latency-optimize` states the expected cost of measuring and asks for approval before any billed run. If the developer allows only a small budget, the results will be directions with rough sizes, and they should be reported that way.